**We've been managing tunnels through the Claude Admin API at `/v1/organizations/tunnels`. A colleague told me those endpoints are already gone now that `/v1/tunnels` exists. Is he right?**

Not quite. The Claude Tunnels API at `/v1/tunnels` does supersede the Admin API endpoints at `/v1/organizations/tunnels`, but the older endpoints remain available during a migration window. For that window, both sets of paths exist. Before you move over, know that the newer Tunnels API is in research preview, may change without a deprecation period, and requires the `anthropic-beta: mcp-tunnels-2026-06-22` header on its requests.